**On MCP release day, is it just the spec text that gets published?**

It's more than the text. On the release date of a Model Context Protocol (MCP) specification version, four things are published:

- the specification itself
- release notes
- implementation and migration guidance
- an SDK readiness summary

If you maintain an MCP implementation and plan to move to the new version, the implementation and migration guidance arrives together with the specification. Release dates come every six months, generally on the last Tuesday of March and September.